Claude Console, Claude Docs, and Claude Help Center are the names that Anthropic's developer offerings took on September 16, 2025, when they were unified under the Claude brand. The Claude Console, formerly the Anthropic Console, is at platform.claude.com, and console.anthropic.com has redirected there since January 12, 2026. Claude Docs was previously Anthropic Docs. The Claude Help Center at support.claude.com replaced the Anthropic Help Center name. API endpoints, headers, environment variables, and SDKs did not change, so existing integrations continued working.